Effects can arrive before any terms are accepted, so settle your answers in advance. A company heading toward the Enterprise Frontier Safeguards beta on Claude Platform may be asked two things about its organization and about each linked organization: how it's used, and whether it processes protected health information (PHI). Declaring that outside people use the product may apply at once, cutting off internal-only access and possibly blocking some requests, and only contacting Anthropic support can reverse it to **Internal use**. That declaration is the **Customer use** answer, given in the Verification Portal (portal.anthropic.com).